**Paused scripts after a stop (Managed Agents, async tools)**

Paused scripts result when the agent has a lot of unread output, even after a stop other than the budget. In Claude Managed Agents (beta) with async tools, the primary thread then stays `running` until you send a message or interrupt, unless a call waits on you. After a few hours with neither, the server sends `session.error` and the thread goes idle with `retries_exhausted`. The server ends paused scripts instead on a subagent's thread, and on the primary thread after an `exhausted` error (`retry_status` type `exhausted`) from outside a model request.